Two callers take part in an OAuth sign-in to an MCP server behind a Claude Enterprise MCP tunnel. Claude calls the metadata, the token endpoint and any dynamic client registration endpoint, while the member's browser calls the authorization endpoint. A check of the finished setup therefore begins on a machine that can reach the authorization endpoint. From that machine, go to claude.ai, open your personal connector settings, and connect the server's connector. Doing so is the way to verify the sign-in.